**Where does Cowork get its skills from, and where do I change the list?**

Cowork loads the skills enabled for your claude.ai account. That is true of both interactive and scheduled Cowork sessions, and the skills are synced at session start. You manage them at [claude.ai/customize/skills/yours](https://claude.ai/customize/skills/yours).

Cowork sessions don't read `~/.claude/skills/`, the personal skills folder that Claude Code uses on your machine, so saving a `SKILL.md` there doesn't add it to Cowork. Enable the skill for your account before the session begins so that it is included in the sync at session start.